Closing out a finished bridge survey, a civil engineering firm wants Claude to stop working in the project's Slack channel. The developer's cleanup script simply removes whatever the channel had stored, and Claude stays on.

The switch is `enabled`, a boolean setting in the Claude Tag API (beta, Claude Enterprise organizations only). C# and Go call it `Enabled`, and claude.ai labels it **Enable Claude Tag in this channel**. The nearest level that sets it wins: the channel first, then its workspace, then the organization's Slack defaults. If all three leave it unset, the value is `true`. Clearing the channel's value therefore returns the channel to an inherited value or to the default, which is on. Turning Claude off takes an explicit `false` in Update Slack Channel:

```json
{"settings": {"enabled": false}}
```